A database designer at an insurance broker is sketching a table that mirrors the team's Message Batches, and she needs column names. The example response of the Claude API's List Message Batches endpoint (`GET /v1/messages/batches`, beta API reference) shows what a batch in the `data` array looks like.

In that example, a batch has:

- `id`, such as `msgbatch_013Zva2CMHLNnXjNJJKqJ2EF`.
- `type`, with the value `"message_batch"`.
- `processing_status`, such as `"in_progress"`.
- `request_counts`, a nested object of counts.
- `results_url`, a URL.
- Five timestamps: `created_at`, `ended_at`, `expires_at`, `archived_at` and `cancel_initiated_at`, written like `"2024-08-20T18:37:24.100435Z"`.

That gives her ten fields per batch. Nine map to single columns, while `request_counts` is an object and needs either a JSON column or one column for each count.